**`checkout` in the commerce-agents shopping agent**

`checkout` is one of the built-in presentation components of the shopping agent in the anthropics/commerce-agents repo, found in `shopping_agent/enrichment.py`. A presentation component is a tool whose call becomes a piece of UI that the host renders. Despite its name, `checkout` is not a payment step: it renders the cart and charges nothing. It is also the only shopping built-in whose name does not begin with `present_`.